`/lovable:db` is the command in the Lovable plugin for Claude Code that manages a Lovable project's Cloud Postgres database. It handles four kinds of task: checking status, provisioning new databases, running SQL queries and retrieving connection info. The plugin's marketplace listing illustrates it with the request "show me all users in my app's database". Before any write or schema-altering SQL is executed, the plugin asks the user to confirm.